**Q: My partner and I have a price range in mind and some savings set aside, and generic advertised rates don't tell us much. Can the Ratehub Mortgage plugin for Claude narrow things down to our situation?**

It can be tailored on three inputs: home price, down payment and location. Ratehub Mortgage, a Claude marketplace plugin for comparing Canadian mortgage rates, lets users customize results with those details. Ratehub says that doing so shows "personalized mortgage rates you can actually qualify for," which is the company's claim in the plugin's listing. In your case, the price range supplies the home price and the savings you plan to put down supply the down payment. The options can then be compared side by side, according to the listing.